**Q: I put `ANTHROPIC_API_KEY` in my Claude Code cloud environment's variables, but the script Claude runs can't see it. Aren't all variables passed through?**

Most are, but not all. A cloud session loads the values from its cloud environment into ordinary environment variables, and commands that Claude runs can read them. Some variables are held back, including these:

- **Model provider credentials**: an Anthropic-hosted environment keeps variables such as `ANTHROPIC_API_KEY` from commands, which explains what you're seeing if your environment is Anthropic-hosted.
- **`OTEL_*` variables**: Claude Code keeps these for its own telemetry export.

Those two are examples and not the complete list of exceptions. An ordinary entry like `NODE_ENV=development` does reach Claude's commands.